**Buckets and intervals in the law-student flashcards skill**

The flashcards skill (`/law-student:flashcards`) in the law-student plugin of Anthropic's claude-for-legal repository sorts cards into four Leitner-style buckets, which are progress levels in the order new → learning → review → mastered. When a student self-assesses a card as `right` during a drill, it moves up one bucket. The next review date then follows fixed intervals: +1 day for new, +3 days for learning, +7 days for review and +21 days for mastered.